**Runbook: returning to a self-hosted Claude Managed Agents server after time away**

This routine is for a developer who has used terminal login before, meaning sign-in through the organization's identity provider followed by `ant` CLI work under a personal identity.

**Start with the terminal.** A newly opened terminal needs the export again, with the URL that your login used:

```bash
export ANTHROPIC_BASE_URL=https://cma.example.com
```

Reserve this terminal for the server. Claude Code and `docker compose` read the same variable, so run them elsewhere.

**Check the token.** What happens at expiry depends on `login_scopes`, a field the administrator sets in the issuer entry of the server's settings file. If it includes `offline_access`, the `ant` CLI renews your token. If it does not, go to the top of the extracted archive and log in once more:

```bash
./cma-server-admin login https://cma.example.com
```

The URL must begin with `https://`. The exception is `http://` to `localhost`, `127.0.0.1`, or `::1`. Include the `-listen` flag if your provider's redirect URI requires one.

**Run commands.** Login writes a profile named `cma-server`. Pass `--profile cma-server` to use it with `ant` commands other than `ant beta:worker`. If you ran `ant auth logout` before leaving, those commands have stopped using the active profile, and without the variable a request can go to `api.anthropic.com`.

**Start workers last.** `ant beta:worker` commands disregard `--profile`. They reach your server when the variable is set. If a worker of yours ran without it and sent its environment key to `api.anthropic.com`, that key must be replaced.